A student working a problem can tell an AI study buddy, "Guide me with hints and questions, don't solve it for me." When reviewing a concept, the instruction becomes "Test my understanding with progressively harder questions." Before an exam, it is "Quiz me and explain why wrong answers are wrong (and why correct answers are correct)." The AI Fluency for Students course on Claude Academy offers these as example study protocols for an AI learning partner.